**Q: I'm a middle school teacher and fairly new to this. If Claude plans a lesson with `k12-lesson-plan-creation`, what format do I get back? Can I change it and print it?**

You can do both. The `k12-lesson-plan-creation` skill, from Anthropic's anthropics/k12-teacher-skills repository, delivers the lesson plan, the student materials and the teacher observation template as editable, printable documents, all in a single output turn.

The format depends on what your conversation supports. When the conversation can make Design pages, you receive Claude Docs and Design pages. When it can't, the skill produces Word documents instead.